Hannah's team at a travel booking startup reaches Claude through Claude Platform on AWS. A colleague handed her a command for editing a customer's record, but it points at `api.anthropic.com` and uses an Anthropic API key, while she works with AWS credentials.

The record is a user profile, which describes an entity that a platform serves, and the operation is the beta Update User Profile endpoint. On Claude Platform on AWS it uses a regional host and a request signed with AWS SigV4, along with session token, workspace ID and version headers:

```bash
curl https://aws-external-anthropic.$AWS_REGION.api.aws/v1/user_profiles/$USER_PROFILE_ID \
    -H 'Content-Type: application/json' \
    -H 'anthropic-version: 2026-10-21' \
    --aws-sigv4 "aws:amz:$AWS_REGION:aws-external-anthropic" \
    --user "$AWS_ACCESS_KEY_ID:$AWS_SECRET_ACCESS_KEY" \
    -H "x-amz-security-token: $AWS_SESSION_TOKEN" \
    -H "anthropic-workspace-id: $ANTHROPIC_AWS_WORKSPACE_ID" \
    -d '{"external_user_details": {"account_status": "suspended"}}'
```

This sample marks the customer's account as suspended and leaves unsent fields as they are.